A contract-summarizing tool sets its effort and thinking options carefully, but the summaries produced by its backup model seem to disregard them. The API returned no error, so the developer has nothing obvious to chase.

The backup comes from server-side fallback, the Claude API beta (header `server-side-fallback-2026-07-01`) that retries a refused request on another model. Each entry in the `fallbacks` list can carry settings of its own, including `thinking` and `output_config`. When a fallback answer ignores the effort or thinking setting, the fix is to set that field on the `fallbacks` entry.

The missing error has an explanation too. If the fallback model doesn't support a value, the setting falls to that model's default, and the API raises no error about it.